**The login package we use matches emails with the language's built-in lowercase function before linking accounts. Good enough for Sign in with Claude?**

No. A built-in case function might also change letters outside A to Z, and a match that is too loose could let a user into another person's account. For Sign in with Claude (beta), a library may link accounts by email only if it follows every comparison rule, including these:

- Lowercase only the letters A to Z, in both the stored address and the ID token's `email` claim.
- Require the whole addresses to be identical.
- Leave dots in place, along with anything after a `+`.

If your package falls short, don't let it link by email. Do the comparison in your own code, and leave any account whose address differs unchanged.